Thinking works with what Claude already has. On the Claude API, the term means the work Claude does before it answers, and that work adds no facts that Claude lacks. A developer should not treat it as a way to supply missing information. Its benefit appears on problems whose answers depend on steps, such as math and coding.